Every workload in a Microsoft Entra tenant can request tokens for the shared Claude API audience, so Anthropic needs a way to tell which managed identity may trade its token for an access token. Pinning the identity's object ID does this: the tighter that condition, the fewer identities can exchange. The object ID goes in the `oid` claim condition, the tenant ID in `tid`, and the audience app registration's client ID (for v2.0 tokens) in `audience`. Together they form the federation rule's `match` block:

```json
{
  "audience": "<APP_ID>",
  "claims": {
    "oid": "9f8e7d6c-1a2b-3c4d-5e6f-...",
    "tid": "<TENANT_ID>"
  }
}
```